Sending tool results is the last step of the tool use workflow with Claude on Amazon Bedrock. The server gathers every tool result part it generated, meaning the formatted output of each tool that Claude requested, and packages them into a user message. It then sends Claude the whole conversation history, together with the original tool schemas that describe the available tools. In the Python helpers of the Claude Academy Bedrock course, the step looks like this:

```python
add_user_message(messages, run_tools(parts))
text, parts = chat(messages, tools=[get_current_datetime_schema])
```